**More than 50 Creative Cloud tools through Claude**

More than 50 tools, spread across Adobe's Creative Cloud apps, are offered through a single connector for Claude. The Claude changelog names three of the apps involved: Photoshop, Premiere, and Express. Someone who already makes things in those apps and wants Claude working alongside them would use the connector that Anthropic's announcement calls Adobe for creativity.